**Who speaks first in a Model Context Protocol exchange**

When an MCP (Model Context Protocol) server emits a result or an error, it is answering a JSON-RPC request that it received earlier, and notifications scoped to that request may precede the answer. Tracing any exchange back to its start under specification revision 2026-07-28 therefore leads to the same party. The side that opens every interaction, by sending JSON-RPC requests and notifications, is the client.